Checking which skills from your Claude settings have reached Claude Code takes one command in the terminal. Skills that came from your Claude account are shown beneath the heading "claude.ai sync." Expect them only on v2.1.273 or later when signed in with that same Claude account, since sessions using an API key or a cloud provider like Amazon Bedrock don't sync skills. The command to type is:

```
/skills
```